A member's access to an account on an organization's Team or Enterprise plan can be taken away when that becomes necessary. These two plans make up Claude for Work, where each member's account and its data are managed on the organization's side. The role with the power to withdraw a member's access is the organization's designated Primary Owner.